# Runbook: recovering from a bad IP allowlist write

This runbook covers the Claude Admin API's IP allowlist endpoints, which are in beta and need the header `anthropic-beta: admin-ip-allowlist-2026-10-22`. A write to `POST /v1/organizations/ip_allowlist` replaces the whole list, so an omitted range can block users and systems.

**What the API already refuses.** While the allowlist is on, two mistakes are rejected with a 400. The code is in `error.details.error_code`, and related fields sit beside it in `error.details`.

- `ip_allowlist_would_lock_out`: the new list leaves out the caller's address. Add a range that covers the returned `current_ip`.
- `ip_allowlist_cannot_remove_last_range`: the new list is empty. Keep a range, or turn the allowlist off in settings first.

Dropping someone else's range passes both checks, so it needs one of the repair routes below.

**Route 1: the settings page.** Read `enforcement.admin_access.type` from `GET /v1/organizations/ip_allowlist` before your first write. With `any_address`, the people who manage the allowlist, such as admins or owners, can open the page from any address, provided the page is available to your organization. Test that from outside the list before depending on it. With `listed_addresses_only`, they must be on a listed address.

**Route 2: another write.** A credential that can replace the list can also repair it, from an address that is still listed. The repair can itself meet a 403:

- `ip_not_in_allowed_range`: your address isn't on the list. Send from a listed one, or try later if you just added its range.
- `sandbox_egress_restricted`: the call came from a Claude sandbox with restricted network access. Send it from outside the sandbox.
- `ip_allowlist_changes_disabled`: Anthropic sets this organization's list. You can read it but not replace it, so contact support.

**Route 3: support.** If neither the settings page nor a credential works, contact Anthropic support at https://support.claude.com.